**The test-driven development workflow in Claude Code**

The test-driven development workflow has four steps:

1. Share the files relevant to your feature with Claude.
2. Ask Claude to think of test cases, telling it specifically not to write any code yet.
3. Select only the tests that look relevant to the feature, and ask Claude to implement those.
4. Ask Claude to write code that passes the tests.

In the fourth step, Claude Code iterates on its solution until the tests pass.